A veterinary clinic's appointment software has an in-house coding assistant built on Claude Opus 4.6. When a developer asks why `reminders.py` skips Sundays, she wants an answer drawn from that file. Her workaround has been pasting the file into chat each time.

A prompt block can replace the pasting. Anthropic's prompting guidance for current Claude models (Claude 4.6 and later, plus Claude Haiku 4.5) includes one wrapped in `<investigate_before_answering>` tags, meant for agentic coding. It opens with these rules:

```text
Never speculate about code you have not opened. If the user references a specific file,
you MUST read the file before answering. Make sure to investigate and read relevant
files BEFORE answering questions about the codebase.
```

With the block in the assistant's prompt, Claude is told to open `reminders.py` first because she named it, and to read whatever files are relevant before answering broader codebase questions.